To work out the earliest removal of a newly deprecated Model Context Protocol (MCP) feature under the standard window, count twelve months from the day its specification revision was released, and ignore the date on the deprecation proposal. SDK authors and implementers already follow revision releases, so anchoring the window there gives them no extra clock to watch. This way of measuring comes from SEP-2596, the Specification Feature Lifecycle and Deprecation Policy, created on 2026-04-17.